`cleanup` is the graceful-shutdown function in `index.js` of the Zoom plugin's S2S (Server-to-Server) OAuth with Redis example. Registered for both `SIGTERM` and `SIGINT`, it removes the cached Zoom token from Redis, closes the server, quits Redis and exits the process.

```javascript
const cleanup = async () => {
  console.log('Shutting down gracefully...');
  await redis.del('access_token'); // Clear cached token
  server.close(() => {
    redis.quit(() => process.exit());
  });
};

process.on('SIGTERM', cleanup);
process.on('SIGINT', cleanup);
```